In the Claude marketplace, the developer tier "Verified" marks plugins whose developers have had their identity checked by Anthropic. One plugin carrying that tier is Adspirer's tool for operating Google Ads and Microsoft Advertising search campaigns, which the marketplace places in the Marketing, APIs and Websites categories. That plugin is called Adspirer Search Ads.